A lab-notebook script saves each experiment's chart as `image.png` on the researcher's laptop. Its author wants Claude to look at the chart but has only a file path, and the request needs the picture itself.

For a local file, the Claude Messages API takes a base64 image block, whose `data` field holds the image as a base64-encoded string. Python's `base64` module produces that string in three steps. The file is opened in binary mode with `"rb"`, its bytes pass through `base64.standard_b64encode`, and `.decode("utf-8")` converts the encoded result into a string.

```python
import base64

with open("image.png", "rb") as f:
    image_data = base64.standard_b64encode(f.read()).decode("utf-8")

image_block = {
    "type": "image",
    "source": {"type": "base64", "media_type": "image/png", "data": image_data}
}
```

The script then places `image_block` in a user message's `content` list, ahead of a text block with its question, and sends it with `client.messages.create()` from the Anthropic Python SDK.